**When people say Managed Agents "isn't ZDR eligible", which API paths does that refer to? Only sessions, I assume, since that's where the transcripts are.**

It reaches further than sessions. The data handling rules for Claude Managed Agents (beta) apply to three endpoints:

- `/v1/agents`
- `/v1/sessions`
- `/v1/environments`

All three share the same status. They are not eligible for zero data retention (ZDR), apart from self-hosted Managed Agents under Legacy ZDR, and they are not eligible for HIPAA, a rule that extends to all Managed Agents sub-features. You are right that sessions are stateful resources whose transcripts persist until you delete them, but the agent and environment endpoints are covered by the rules as well.